**Decision guide: what counts in an Infor M3 result**

The Claude for Manufacturing plugin's ERP connector file, `shared/erp-connectors.md`, tells its skills how to decide what an Infor M3 response means before any number is reported.

**Did the call return an error?**
- If a list call says "Record does not exist", nothing was found. The result is empty, and it is never reported as zero or as a failed check (see `absent-is-not-zero.md`).
- If the error says anything else, the check failed and is reported together with the failing call.

**Did it return 30 or more rows?**
- If so, treat the list as incomplete, because M3 cuts searches off at about 30 rows silently. Narrow by date, item or status and repeat until a page holds fewer, then note the slicing in the data quality report.

**Is the status a name or a number?**
- M3 can send either, and the logic is keyed on the code. A purchase order search on `Put-away` can return `"75"`.
- On purchase orders, `75` means put away and `85` invoiced. On order lines, `66` means delivered, `77` invoiced and `90` deleted.

**Is the record deleted?**
- A record with code `90` stays out of every count.

**Is the stock available?**
- M3 keeps inspection status on the balance, in `BalanceIdStatus`: `1` is under inspection, `2` is approved and `3` is rejected.
- Stock at `1` is not available stock. When the plugin works out containment for a nonconformance report (NCR), it reads that stock as already held.